A developer switches a product description generator from Claude Sonnet 4.6 to Claude Sonnet 5 and changes nothing else in the Claude API request. Some responses now include blocks of reasoning that the code never asked for.

The default has changed. On Claude Sonnet 5, adaptive thinking is on unless it is turned off. In this mode the model emits thinking blocks, and how readily it does so can be steered by prompt. Any request that lacks a `thinking` field runs with adaptive thinking. The identical request on Claude Sonnet 4.6 ran without thinking, so omitting the field no longer has the old meaning.

To switch thinking off entirely on Claude Sonnet 5, the request must say so:

```text
thinking: {type: "disabled"}
```

For workloads that had thinking off on Claude Sonnet 4.6, it is also worth trying thinking on with lower effort levels.